Over the weekend, Leila, a marketing analyst, linked her work Microsoft account to Claude from her personal laptop. Back at her company-issued machine on Monday, she still gets an error with AADSTS53000 whenever Claude searches OneDrive.

For Claude's Microsoft 365 connector, AADSTS53000 means a Microsoft Entra Conditional Access policy requires a compliant device. The similar code AADSTS530003 means a policy requires a managed device. In both cases the member needs to reconnect from a device that meets the policy.

Simply moving to the work machine didn't help because the connector's server-side requests carry the device recorded when she connected, not her current one. Leila should disconnect Microsoft 365 in Customize > Connectors and connect again from a device that satisfies the policy. The Microsoft 365 connector security guide covers these codes further.